A grants officer at a university is collecting examples of Australian scientists who have had AI companies back their research directly, so she can point her own faculty to precedents. Two come from the Garvan Institute of Medical Research. Professor Joseph Powell and Professor Daniel MacArthur, both senior Garvan researchers, received support through Anthropic's AI for Science program. She notes one detail for her list of affiliations: MacArthur is jointly based at Garvan and the Murdoch Children's Research Institute. Their work differs too. Powell studies how genetic differences cause disease, to find new drug targets, and MacArthur works on diagnosing rare genetic conditions at the Centre for Population Genomics, a joint initiative of Garvan and the Murdoch Children's Research Institute.